A front-end developer is designing an internal page that summarizes one Claude project: its title, purpose, custom prompt, age, and a link for opening it. She needs to know which fields she can fill.

The Claude Compliance API's `ProjectRetrieveResponse`, its detailed project object, covers these. `name` and `description` give the project's name and description. `instructions` holds its custom instructions or prompt. `attachments_count` is the number of attachments in the project, and `created_at` is the creation timestamp in date-time format. `href` is a URL to view the project in claude.ai, but it can be null, so her link needs a fallback.

For the owning organization, `organization_uuid` gives the UUID of the organization the project belongs to. A second field, `organization_id`, holds a tagged ID and is deprecated.